A beta label can suggest an opt-in feature, but that reading is wrong for refused turns in Claude Managed Agents. Safety classifiers can stop a response there at any time, just as they can in the Messages API, since the behavior is always on in both. What separates the two APIs is maturity: Managed Agents is marked Beta (on the Claude API and Claude Platform on AWS), while the Messages API is marked Available. The behavior that carries these two labels is named streaming refusals.